The sign-in sample and the Linked billing sample for Claude Platform OAuth (beta, subject to change) follow one design, so converting the first into the second touches two spots. The `href` goes from `/auth/claude` to `/claude/billing/link`, and the words go from "Sign in with Claude" to "Link your Claude organization". The result, with the SVG abbreviated:

```html
<a class="claude-button" href="/claude/billing/link">
  <svg ...>...</svg>
  Link your Claude organization
</a>
```

The `claude-button` class and the logo SVG stay untouched.